Run-to-run variation can swallow a cost difference between two prompts. In one cleanup experiment on a Claude app, both cleaned cells looked more expensive than the incumbent, yet later repeats of the incumbent's identical configuration showed a spread wide enough to contain them. No conclusion about higher cost survived. A different conclusion did: each cell had come in above the top of the range predicted for it beforehand. Those advance ranges were pre-registered 80% cost intervals.